**Q: A colleague told me that in our browser app built on the Zoom Video SDK, all the participants' videos should share a single rendering control. Is that correct? Giving each person their own seemed tidier to me.**

Your colleague is correct. For the Zoom Video SDK on the web, the known-limitations reference of the Zoom plugin, a partner-built plugin in Anthropic's knowledge-work-plugins repository, puts it this way: "Use ONE rendering control for all videos, not one per participant."

The reason it gives is performance: multiple rendering controls severely degrade it. In a session with six participants, for example, the reference's advice means one control that handles all six videos rather than six separate controls.